`beta_agent_toolset_20260401`, imported from `anthropic.lib.tools.agent_toolset` in the Python SDK, supplies the built-in toolset for a self-hosted sandbox worker in Claude Managed Agents (beta). Unpack it in the `tools` factory and append your custom tool, an async function decorated with `@beta_async_tool`. The `/workspace` directory must exist before this worker starts.

```python
import asyncio
import os
from anthropic import AsyncAnthropic, beta_async_tool
from anthropic.lib.environments import EnvironmentWorker
from anthropic.lib.tools.agent_toolset import beta_agent_toolset_20260401


@beta_async_tool
async def get_order_status(order_id: str) -> str:
    """Look up an order in the internal fulfillment system by order ID."""
    return f"Order {order_id}: shipped"


async def main() -> None:
    environment_key = os.environ["ANTHROPIC_ENVIRONMENT_KEY"]
    environment_id = os.environ["ANTHROPIC_ENVIRONMENT_ID"]
    async with AsyncAnthropic(auth_token=environment_key) as client:
        await EnvironmentWorker(
            client,
            environment_id=environment_id,
            environment_key=environment_key,
            workdir="/workspace",
            tools=lambda env: [*beta_agent_toolset_20260401(env), get_order_status],
        ).run()


asyncio.run(main())
```